A tool that executes Claude's Python hands back anything that code prints, URLs included, and Claude Platform's web fetch tool would by default accept those URLs. You can cut off that one tool while keeping the rest as sources. Bear in mind that the remaining client-side tools may still echo Claude's words, as a quoting error message does. With a client tool named `run_code` defined in `tools`, list it in an `"except"` filter on the web fetch tool:

```json
"url_sources": {
  "client_tool_results": {
    "type": "except",
    "tools": [{ "type": "tool_reference", "name": "run_code" }]
  }
}
```